**Keeping callers from running commands on your gateway host**

Known flaws in older releases of the LiteLLM proxy include some that allow a caller to execute commands on the machine hosting the gateway. An organization routing the Claude for M365 Office add-ins through LiteLLM should therefore deploy a stable release that is current and move to a newer one each time a security fix is published. The deployment shouldn't track `latest`. It should specify an exact version or an image digest, a practice called pinning.